Seeing `'claude-sonnet-5-5' does not support tool types: computer_20251124.` means a request to Claude Sonnet 5.5 went through Google Cloud or the Claude API with the earlier computer tool in `tools`. The status is 400. On Amazon Bedrock that same tool continues to be accepted for this model, so the platform decides the outcome. Where the error occurs, change the entry to `{type: "computer_toolset_20260801"}`.